**Q: My custom file-suggestion command never runs when I type `@` in the Claude desktop app. Did I misconfigure it?**

Probably not. In a local session of Claude Desktop's Code tab, the `@` file picker builds its own file list. It doesn't run the command you set in the Claude Code setting `fileSuggestion`.

The same picker also doesn't read `respectGitignore`, so changing that key won't alter the files it lists. Both differences exist because the Code tab replaces the terminal interface. The two keys still apply when you run Claude Code in the terminal, so there is no need to remove them from your settings.